**I've got a long list of tools, and I'd rather Claude didn't see them all at the start. Can some be held back until they're needed?**

The Claude Messages API has an optional boolean for this called `defer_loading`. Set it to `true` on a tool definition in the `tools` array, and that tool is left out of the initial system prompt. It gets loaded under one condition only: when tool search returns it via a `tool_reference`. Plan for that dependency, because a deferred tool that tool search never returns is never loaded.

```json
{
  "name": "get_stock_price",
  "description": "Get the current stock price for a given ticker symbol.",
  "input_schema": { "type": "object" },
  "defer_loading": true
}
```